Rosa maintains the internal tooling for a small logistics company. Her manager has asked her to learn how to connect the company's own systems to Claude, and she would like a structured path with a clear finish rather than a pile of scattered blog posts. She also wants some way to check at the end that the material stuck.

Claude Academy has a course for this, titled "Build an MCP server". MCP is an open standard, and the course teaches building a server for it. After the lessons, the course closes with one quiz, labeled "Course quiz" and marked as quiz 1 of 1, which is listed at 15 minutes. The quiz comes right after the lesson "Keep long-running MCP tools from timing out". The step after the quiz is a completion badge, so Rosa's route runs through the lessons, then the quiz, then the badge.